**Signing up for Claude Pro in the Claude app for iOS, step by step**

*Exact steps to get Pro on the iOS app, please.*

To subscribe to the Claude Pro plan from the Claude app for iOS, take these five steps in order:

1. Open the Claude app, then open the side menu.
2. Tap the gear at the bottom left. Your initials or photo may appear there instead of a gear.
3. In Settings, find the "Get more Claude" card and tap "Upgrade."
4. Tap "Get Pro plan."
5. Follow the payment instructions.

The last step completes the sign-up as an in-app purchase.